Daniel is building an internal chat front end that drives Claude Code from a script. After each reply he wants to show a guess at what the user will type next, and for now he uses a hard-coded list of follow-up questions.

The `--prompt-suggestions` flag supplies those guesses. Claude Code emits a `prompt_suggestion` message, holding a predicted next user prompt, after each turn that generates one. The flag requires three others: `--print` (short form `-p`, which runs without interactive mode), `--output-format stream-json`, and `--verbose`.

```bash
claude -p --prompt-suggestions --output-format stream-json --verbose "query"
```

Daniel's interface can watch the stream for `prompt_suggestion` messages and display them. It shouldn't count on getting one every time, because very short conversations can produce none.